**Q: I've shipped a few Zoom Video SDK apps, and my hunch is that `canStartRecording()` can fail on Windows simply because a recording is already going. Is that one of the causes?**

It is. `canStartRecording()` is the check on `IZoomVideoSDKRecordingHelper` that reports, as a `ZoomVideoSDKErrors` value, whether cloud recording can begin. The Windows Video SDK cloud recording guide in the partner-built Zoom plugin (anthropics/knowledge-work-plugins) gives three causes for an error from it. The user may not be the host or may lack recording permission. Cloud recording may not be enabled for the account. Or, as you guessed, a recording may already be running. The guide's suggested fix is to check permissions and account settings.